After asking Claude Code to tidy a data-loading cell in his Jupyter notebook, a marketing analyst opens the file and finds that the table beneath the cell has vanished, along with the cell's run number. He worries that something broke.

Nothing went wrong. Claude Code edits notebooks with its NotebookEdit tool, and when that tool replaces a code cell, the cell's execution count and its saved outputs are cleared from the file. To bring the table back, he re-runs the replaced cell. He should also re-run every cell that uses functions or variables defined there. In his notebook, the edited cell builds the dataset that two later chart cells draw from, so he runs those two again as well.